# Which usage field should I read? A guide for the Claude Agent SDK

The Claude Agent SDK puts usage data in two places. Assistant messages hold token counts for each step, meaning each request/response cycle inside a `query()` call. The result message holds cost: a cumulative estimate and a split by model. Start from the question you want answered, then pick the spelling for your language.

| What you want | Message to read | TypeScript | Python |
|---|---|---|---|
| Tokens used in one step | Assistant | `message.message.usage` | `message.usage` |
| The ID for that usage | Assistant | `message.message.id` | `message.message_id` |
| Cost for each model | Result | `modelUsage` | `model_usage` |
| Estimated total | Result | `total_cost_usd` | `total_cost_usd` |

**To find an expensive step**, read the assistant messages. In TypeScript you go one level down, because the assistant message contains a `BetaMessage` at `message.message`, and its `usage` object has `input_tokens` and `output_tokens`. In Python, `AssistantMessage` is a dataclass that exposes usage and ID as its own attributes.

**To compare models**, wait for the result message. The per-model breakdown lives there and not on the assistant messages. Note the casing: camelCase in TypeScript, snake_case in Python.

**To get one number**, read `total_cost_usd` from the result. It is a client-side estimate and not a billing record.

**To choose between the two SDKs**, leave cost tracking out of the decision. TypeScript and Python rely on the same underlying cost model and expose equally detailed data. Porting tracking code between them means renaming fields and adding or removing the `message.message` layer.